**Hand-written `managed-settings.json` for Claude Desktop on 3P**

A hand-written `/etc/claude-desktop/managed-settings.json` configures Claude Desktop on third-party (3P) on Linux with keys at the top level. Each key is named exactly as in the configuration reference, with no wrapper object around the keys and no nesting of them:

```json
{
  "inferenceProvider": "gateway",
  "inferenceGatewayBaseUrl": "https://gateway.example.com",
  "inferenceGatewayApiKey": "sk-example",
  "inferenceCustomHeaders": { "X-Tenant-Id": "acme" }
}
```